A lawyer supporting three product teams at an education software company is tired of copying specs into a chat window. Her teams track launches in Jira, and she would like new tickets to arrive on their own.

The product-legal plugin in Anthropic's anthropics/claude-for-legal repository covers this in its cold-start-interview skill, which tells users how to connect anything that shows as not connected. Its Jira example gives two routes. In Claude Cowork: Settings → Connectors → Add → Jira → sign in. In Claude Code: add the Jira MCP to the config, or use `/mcp`. The plugin works without Jira, in which case she pastes PRDs (product requirements documents) and review docs directly. Connecting it lets the plugin's launch-watcher agent pull tickets automatically, which is the result she is after.